A tester at a furniture retailer is running an automated browser session through the checkout flow. A tiny badge on the cart icon shows a number, but in the full screenshot it is too small to read.

The Claude Messages API has a browser action for this called `zoom`, whose input object is `BrowserZoomInput`. The action returns a cropped screenshot of one region of the viewport, scaled up for closer inspection. It is useful for small icons, buttons or text, which covers her badge.

She does not have to convert any positions. The region's coordinates are in the same viewport-pixel space as a full screenshot, so the numbers that locate the badge in the full image also define the crop:

```json
{ "region": [1180, 20, 1260, 70] }
```